**I like reading Claude Code's output at my own pace. Can I stop the view from chasing new text every time I send a message?**

Yes. The behavior is called auto-follow, and in Claude Code's fullscreen rendering (a research preview) it keeps the conversation view on the latest output. Scrolling up pauses it, but only temporarily: reaching the bottom again, for instance, resumes it.

For a pause that lasts, run `/config` and switch the Auto-scroll setting to off. With Auto-scroll off, auto-follow stays paused even after you send a message or scroll down to the bottom of the conversation.